**Do I paste the `<style>` block right above the "Continue with Claude" link?**

*First time adding a third-party login, so I'm unsure how the two snippets fit together.*

They go in different places. The `<style>` block with the `.claude-button` rules belongs in your page's `<head>`, and the `<a>` element goes wherever the button should appear.

```html
<head>
  <style>
    /* .claude-button rules */
  </style>
</head>
```

One exception applies. A Content Security Policy (CSP) tells the browser what a page may load or run, and if yours doesn't allow inline styles, you copy the block's rules into your site's style sheet instead. This holds for both the sign-in and Linked billing buttons of Claude Platform OAuth, which is a Beta Service that can change and might not suit production use.